The problem a founder assumed at the outset is not always the one that validation uncovers, and a solution has to address the uncovered one. Three questions put to Claude help challenge a concept at this point: "What are the gaps? What alternatives exist? What would have to be true for this solution to work at scale?" They are asked after the validation work is done, when the final solution concept is being designed, a step that Anthropic's Founder's Playbook treats as a reality checkpoint.